**"Require SSO for Claude" and "Require SSO for Console" before deleting a connection**

"Require SSO for Claude" and "Require SSO for Console" are the settings that make single sign-on (SSO) required for each product. When an administrator is about to delete the SSO connection of a Claude or Claude Console organization, as happens when switching identity providers, both settings should be turned off first if they are on. Otherwise, people can be blocked from signing in until the change takes effect.